An organization's processes, and not the tool itself, become the hard part once agentic coding moves from something individuals use to an org-wide default. That claim is made in the description of a Code with Claude session given by Fiona Fung, Director of Engineering for Claude Code, whose subject was how to run an AI-native engineering organization.